# Troubleshooting: an MCP extension is inactive or stopped working

These entries cover Model Context Protocol (MCP) extensions, the optional additions to the core protocol that are staged as Experimental, Beta or Stable.

**Symptom: no events arrive with MCP Events.**
MCP Events (`modelcontextprotocol/ext-events`) is an official Beta extension, with its destination not yet stated, for subscribing to events in upstream systems and receiving them by polling, push or webhook. First confirm that it was enabled. Every MCP extension is off by default, whatever its stage, until the developer explicitly opts in.

**Symptom: the SDK has no support for the extension.**
This is not a conformance defect. An MCP SDK can conform to the protocol without implementing any extension, and its maintainers decide with full autonomy which ones to support. An SDK that does support extensions should list them in its documentation, so check that list.

**Symptom: both peers advertise the extension, but one declines to enable it.**
Compare the `revision` string in each side's settings object for that extension. Experimental and Beta extensions should add or increment it after a breaking change, and a missing value stands for the initial revision. A peer that is handed an unfamiliar `revision` should not enable the extension, so declining is the expected behavior.

**Symptom: an Experimental extension broke after an update.**
Two revisions of an Experimental extension need not be compatible. Implementers should pin to a tag or commit.

**Symptom: an Experimental extension has been archived or is gone.**
Core Maintainers keep oversight of experimental extensions and are able to archive or remove them.